**Matching portal entries to a project spreadsheet**

An agricultural sensor company tracks its Google Cloud projects in a spreadsheet, one row per project ID. After linking three of them in Anthropic's Verification Portal, a developer compares the portal's list with the sheet and finds no match by name.

Nothing went wrong. Two different identifiers are involved. When you link a Google Cloud project, the portal asks for the project ID and specifically not the project number. Once the project is linked, the portal displays it under its project number instead of the ID that was typed in.

To reconcile the two lists, the developer adds a column with each project's number and compares on that. Each account's page in the portal also shows a status, and **Linked** confirms that the link succeeded.